**Aiera plugin: company document tools**

Aiera's plugin in the Claude marketplace lists four tools for company documents, shortened to "doc" or "docs" in the tool names:

```
find_company_docs
get_company_doc
get_company_doc_categories
get_company_doc_keywords
```

One of them is a `find_` tool and three are `get_` tools, named for a document, for document categories and for document keywords. They are distinct from the plugin's filing tools, `find_filings` and `get_filing`.